**Handover note for the next maintainer of our Claude Terraform configuration**

You are inheriting Claude Managed Agents resources, plus their workspace, managed with the beta `anthropics/anthropic` Terraform provider. Four behaviors are worth knowing before your first change.

*A failed destroy may be intentional.* The provider's `deletion_protection` setting starts switched on. While it is on, Terraform can neither destroy nor replace that resource. The way through is two applies: one that turns protection off, then the one that removes or replaces the resource. Some types lack the setting entirely, so don't count on it to catch every mistake. Show the plan to the person who owns the resources, and apply, destroy or disable protection only after they agree.

*"Destroy" means different things.* Removing an `anthropic_skill` deletes all of its versions. Removing an `anthropic_workspace` archives the workspace permanently and ends its API keys. For any other type, read the provider's deletion-protection docs page and the Terraform Registry entry first.

*State is readable.* Our agents' system prompts, the content of memories and any inline skill files sit in Terraform state as plain text. Keep the state in a backend that is encrypted and restricts access.

*Secrets take a separate route.* They go into write-only arguments, recognizable by the `_wo` ending, which need Terraform 1.11 or later. The value comes from an ephemeral variable:

```hcl
variable "credential_secret" {
  type      = string
  ephemeral = true
}
```

Every `_wo` argument has a matching `_wo_version`, which you set alongside it. When you rotate a secret, change that version as well, because the change is what sends the new value.